**Q: What changes in math-proof siege when the first few rounds don't crack the problem?**

The run escalates. The siege skill of the math-proof plugin for Claude Code has a setting called ESC_ROUND, the escalation round, which is 4 unless overridden by name. From round ESC_ROUND on, if no complete proof or disproof is in hand, a round may hold up to WAVE_DEEP questions, and these go to higher-effort workers, the `math-proof-worker-deep` subagents.

The questions also become focused. All but at most two of them aim at the one statement still missing from the proof. Before ESC_ROUND, the judge writes at most WAVE questions per round.